**Doesn't the launch-watcher agent in claude-for-legal lump kids and teenagers into one "minors" privacy flag?**

It doesn't. The launch-watcher agent in the Product Counsel Plugin keeps two separate age-related privacy triggers. A ticket mentioning "under 13", "children" or "COPPA" triggers a children's privacy review. A ticket mentioning "teen", "minor", "13-17", "age-appropriate" or "student" triggers a teen / age-appropriate-design review instead. The agent's definition file describes the teen review as a "different regime, different calibration", so the word "minor" in a Jira or Linear ticket points to the teen review and not the children's one.